**Checking an RBAC Group from the command line**

An administrator in a Claude Enterprise organization who wants to see a group's name and role IDs from a terminal can do it with one curl command. After setting `RBAC_GROUP_ID` to the group's ID and `ANTHROPIC_API_KEY` to the API key, the request is:

```bash
curl https://api.anthropic.com/v1/organizations/rbac_groups/$RBAC_GROUP_ID \
    -H 'anthropic-version: 2026-10-21' \
    -H "Authorization: Bearer $ANTHROPIC_API_KEY"
```

This calls the Claude API endpoint named Get RBAC Group. It is part of the RBAC Groups API, which organizations outside Claude Enterprise cannot use.